**Tempting shortcuts in a Claude application eval, and what to do instead**

Building an eval for a Claude-powered app means assembling inputs, writing a runner that executes the app on each one, and choosing how outputs get graded. Each stage offers a shortcut that saves a little time and damages the result.

| Stage | Shortcut | What to do instead |
|---|---|---|
| Collecting inputs | Export production traffic now and discuss data handling later. | Ask the retention and PII (personally identifiable information) questions first. They are not optional, and they belong before the pull rather than after the file is committed. |
| Designing the grader | Finalize the rubric for an LLM judge because it reads well. | Always show graded examples to the person who will use the eval before the rubric is locked in. |
| First run | Slip in a tiny pilot while the rubric is still under discussion. | Wait for the eval owner's explicit go-ahead before the first paid call. Moving quietly from refining to running loses trust faster than it spends tokens. |
| Writing rows | Record a successful case even though a required field is absent. | Have the runner raise an exception and leave the row unwritten. |
| Reading results | Accept a metric that is identical for every case as a sign of consistency. | Suspect a fault. A flat constant is almost never a real measurement and usually traces to a mismatched field name, a silent lookup failure, or a default that covered an exception. |

The last two rows are connected: when a runner fills gaps with a fallback value instead of raising, that value can repeat in every row and look like data.